Connection and credential settings in the Enterprise Admin Console, Anthropic's hosted console for Claude Desktop 3P configuration, never change in a running session of Claude Desktop. The model list is the one exception: in Claude Desktop 20.12914.0 or later, a change to it applies without a relaunch, unless another change needs a relaunch, in which case the new list waits for it.